**`only` and `except` lists compared in `web_fetch.url_sources`**

In the Anthropic Terraform provider, the `anthropic_beta_bedrock_agent` resource represents a Managed Agents agent on Amazon Bedrock. Two attributes under its `web_fetch.url_sources` setting select the tools whose results supply URLs for the `web_fetch` tool: `client_tool_results` for custom tools, and `server_tool_results` for `web_search` and `web_fetch`. Each of the two states its choice through the optional nested attributes `all`, `except`, `none` and `only`. Of these four, `only` and `except` carry a `tools` list, and the two lists have opposite meanings. The table compares them as they appear under `client_tool_results`.

| | `only.tools` | `except.tools` |
|---|---|---|
| What it lists | Tools whose results contribute URLs | Tools whose results do not contribute URLs |
| Number of entries | 1 to 128 | 1 to 128 |
| Names | Each one different | Each one different |
| Empty list | Rejected | Rejected |
| What to use in place of an empty list | "none", to allow no tool's results | "all", to leave out no tool's results |

The `except.tools` rules in the right-hand column hold under `server_tool_results` as well.

Entries in both `client_tool_results` lists have an identical shape. Each one needs a `name`, a required string that gives the name of the tool. Matching is exact and treats upper and lower case letters as different, so an entry written with a capital letter does not match a tool whose name is all lower case.